After changing managed settings so that a Claude Code mod's skipped hooks can run, an administrator can confirm the result on any machine with v2.1.299 or later: the note in `/plugin` that named those hooks should no longer appear in a session there. The built-in guard may still be present for a time even though `sec-default@builtin` was dropped from `prependPlugins`. It remains until the server has confirmed the settings for that session, which applies when the list is delivered through server-managed settings.